A purchasing assistant places supply orders through a vendor's desktop program, and the office manager wants to approve anything that spends money. The developer put the approval prompt after each of Claude's turns, then found an order already submitted when the prompt appeared.

With the computer use tool (`computer_toolset_20260801`) on the Claude API, one response can hold a batch action: several `tool_use` blocks that the application runs in order. Typing a quantity and clicking the order button can both arrive together, so a multistep action may finish within a single turn.

An application that asks a person to confirm consequential actions should make that check before each block runs. In the assistant's executor, the check moves inside the loop over blocks, ahead of the code that performs the action, so the manager is asked before the click that submits the order.